**Null attestation after `control_failed` or `accepted_risk`: which statuses are normal?**

For the daily comparison of Compliance API activities with the Security posture endpoint, suppose the newest stored activity is `attested`, `changed`, or `renewed` and the response's `attestation` is `null`.

With `control_failed` (attested as Failed), the verdict is Expected when `status` is `failed`, any status the automatic check gives, or `not_attested` from the end date on. The end date is `review_date`, in UTC. From that date on, act once when `status` leaves `failed`.

With `accepted_risk`, the verdict is Expected when `status` is `passed`, `matches_profile`, or `exceeds_baseline`. Here you store a placeholder, a stand-in record keyed on the control and kept apart from your stored activities.